**`model` in `results.jsonl`: config value or response value?**

Response value. When you hill-climb a Claude-powered app against an eval, each row of a round's `results.jsonl` must record the `model` that the Claude API response reports, such as `claude-opus-5-6`, and never the name read from your app's configuration.

Pricing is the reason. The runner doesn't compute cost; `cost_usd` is derived later by pricing the row's `usage` token counts at the rates for the row's `model`. Because every row names the model that actually answered, swapping models between rounds cannot leave a stale rate in the derived cost.